Which tools can Claude use when requests go through Amazon Bedrock's Messages API? Running shell commands, editing text, keeping memory, and operating a browser or computer are covered by the supported Bash, Text editor, Memory, Browser use, and Computer use tools. The server-side group, made up of web search, web fetch, code execution, and advisor, is missing. This split applies to `bedrock-mantle`, the endpoint of Claude in Amazon Bedrock.